A project that a colleague shared with you in the web app won't show up in Claude Desktop after you bring your data over. Neither will files a colleague placed in your projects, or files you placed in a colleague's project. What does arrive is your conversations with their attachments, plus projects you created yourself, including their instructions and the files you added. That is the scope of the Claude for Government Web import.